**Getting at the pixels of a Zoom video frame**

Before processing raw video from a Zoom meeting on Windows, code needs the frame's size and a pointer to each of its three planes. Width and height come from `GetStreamWidth()` and `GetStreamHeight()`. Brightness data is at `GetYBuffer()`, blue-difference color at `GetUBuffer()`, and red-difference color at `GetVBuffer()`. All five methods belong to the Zoom Windows Meeting SDK's frame type, `YUVRawDataI420`, which applications receive as a pointer.

```cpp
int width = data->GetStreamWidth();
int height = data->GetStreamHeight();
const char* yBuffer = data->GetYBuffer();
const char* uBuffer = data->GetUBuffer();
const char* vBuffer = data->GetVBuffer();
```